**Q: I'm new to bookkeeping. My understanding is that when payroll is recorded, the cash credit is the take-home pay that actually went out, and the taxes get credited to liability accounts instead. Is that how the small-business plugin does it?**

Yes, that matches the standard entry in the Books Sync reference of the payroll-prep skill in Anthropic's small-business plugin. It lists three credits:

- **Payroll liabilities — taxes withheld**, sourced from employee withholding.
- **Payroll liabilities — employer taxes**, sourced from the employer share.
- **Cash**, sourced from net pay actually disbursed.

So the taxes sit in two separate liability accounts, one for what was withheld from employees and one for the employer's portion. These three credits balance against two debits: wages expense (or job cost) and employer payroll tax expense.